Jonas, a freelance web developer, launches Claude Code through a shell alias that adds a second folder with `--add-dir`. One day the alias points at a client's folder he hasn't looked through yet. At startup Claude Code asks whether he trusts that directory. He wants to decline and keep working in his main project.

Declining used to exit. Claude Code 2.1.336, released December 3, 2026, changed answering No at the startup `--add-dir` trust prompt to start the session without that directory in most cases. Jonas picks No, and the session typically opens with the client's folder left out.

The behavior holds in most cases rather than all, so an exit after No remains possible. If Jonas actually wants to quit at that prompt, pressing Esc still exits.